**Q: Order of preference for redline edits in the commercial-legal nda-review skill?**

The nda-review skill in Anthropic's commercial-legal plugin (anthropics/claude-for-legal) tells Claude to work from the smallest unit upward:

1. Replace a word before a phrase, for example "twelve (12)" to "twenty-four (24)".
2. Replace a phrase before a sentence, for example "paid by the Buyer" to "paid and payable by the Buyer".
3. Restructure a subclause before replacing the sentence, for example by adding "(a)" and "(b)" to split a compound condition.
4. Replace a sentence before replacing the clause.

At each step the aim is the smallest edit that still reaches the position in the team's playbook, its recorded set of contract positions.